**Annotated listing: from a local MCP process to a finished Claude answer in Go**

An MCP server publishes tools that a client can list and call. The Go SDK for the Claude API ships an `mcp` package that turns those tools into tools for the tool runner (`BetaToolRunner`, beta), so leave the conversion of schemas and results to the package. Install it before anything else:

```
go get github.com/anthropics/anthropic-sdk-go/v2/mcp
```

The listing assumes that `client`, `ctx` and `params` (an `anthropic.BetaMessageNewParams` value) already exist.

```go
import (
    "github.com/anthropics/anthropic-sdk-go/v2/mcp"
    mcpsdk "github.com/modelcontextprotocol/go-sdk/mcp"
)

// (1)
mcpClient := mcpsdk.NewClient(&mcpsdk.Implementation{Name: "my-app", Version: "1.0.0"}, nil)
// (2)
session, err := mcpClient.Connect(ctx, &mcpsdk.CommandTransport{Command: exec.Command("mcp-server")}, nil)
if err != nil { log.Fatal(err) }
// (3)
defer session.Close()

// (4)
var tools []anthropic.BetaTool
for mcpTool, err := range session.Tools(ctx, nil) {
    if err != nil { log.Fatal(err) }
    tool, err := mcp.NewBetaTool(mcpTool, session)
    if err != nil { log.Fatal(err) }
    tools = append(tools, tool)
}
// (5)
runner := client.Beta.Messages.NewToolRunner(tools, anthropic.BetaToolRunnerParams{BetaMessageNewParams: params, MaxIterations: 5})
message, err := runner.RunToCompletion(ctx)
```

1. The MCP client comes from the MCP Go SDK, imported under the alias `mcpsdk` because both import paths end in `mcp`.
2. `Connect` opens a session over a `CommandTransport` that wraps the `mcp-server` command.
3. The session has to remain open until the runner is done, and `defer` postpones the close to the end of the function.
4. Each tool that `session.Tools` yields goes through `mcp.NewBetaTool` and is collected in a `[]anthropic.BetaTool`.
5. The slice goes to `NewToolRunner`. `RunToCompletion()` suits one-shot use like this one, while the `All()` iterator lets you process each message and `NextMessage()` advances step by step.

When the MCP server is remote and the API can reach it, the MCP Connector is the alternative to this code.